**When I swap models for a single Managed Agents session and ask for an effort level that model can't do, does it quietly fall back to the nearest level?**

It returns a 400 error, so don't count on a fallback. In Claude Managed Agents, a per-session `model` override replaces the agent's `model` object for one session, and `effort` inside that override must be a level the chosen model supports. The level strings are `low`, `medium`, `high`, `xhigh` and `max`, but a correctly spelled level still fails when the model in the override doesn't support it.

After that 400, you can retry with a level the model does support. You can also leave `effort` out of the override, in which case the session runs at that model's default effort level.